**Go SDK sends `Authorization` next to my `X-Api-Key`**

*I set `X-Api-Key` by hand for our proxy in the Anthropic Go SDK and never call `option.WithAPIKey`. An `Authorization` header still shows up. Where's it from?*

Check whether `ANTHROPIC_API_KEY` is set. The Go SDK for Claude API version `2026-10-21` sends a key found in that variable as `Authorization: Bearer <key>`. To use `X-Api-Key` alone, set that header and delete the other:

```go
client := anthropic.NewClient(
	option.WithHeader("X-Api-Key", apiKey),
	option.WithHeaderDel("Authorization"),
)
```

`option.WithHeader` supplies what the proxy reads, while `option.WithHeaderDel` keeps the environment's key from going out as a second credential.